A transparency log is a technique that makes a record tamper-evident, and Anthropic uses it (in beta) for Access Transparency events on Claude Platform. Entries are only ever appended. Each time the log grows, the operator signs a checkpoint, a short statement that commits to every entry so far through a Merkle tree hash. A verifier who kept a checkpoint will notice if an entry it covered is removed or rewritten. Certificate Transparency and the Go module checksum database are built the same way.